**Instant forms: does Meta Ads Skills by PaidSync.ai handle them?**

Yes, through the `meta-lead-ads` skill, which both reviews and builds Meta lead ads, the ads that use instant forms. It looks at cost per lead by ad and by form, and it weighs the form type and the questions asked against lead quality. The skill also examines how leads reach the CRM (the customer relationship management system) and how fast they get there. It is one of seven skills in the Meta Ads Skills by PaidSync.ai plugin on the Claude marketplace.